**Q: How fast did Bain employees pick up Claude, and did any one tool stand out?**

Adoption was quick. In the pilot phase alone of Bain & Company's Claude rollout, more than 7,000 Bain employees were actively working with Claude within a few weeks of getting access. Claude for Excel saw strong uptake: more than two-thirds of pilot participants adopted it. Both figures describe the pilot phase and were reported in the August 25, 2026 announcement of Bain's partnership with Anthropic. The full rollout reached all 19,000 Bain employees.